**Which `view` requests tend to catch custom handlers for Claude's memory tool off guard?**

Two, and both come from the tool description that Claude is given. First, it says that `view` displays image files with the extensions `.jpg`, `.jpeg` and `.png`, so a path such as `/memories/chart.png` is one your handler should be prepared to receive.

Second, it says that the text view of a file longer than 16,000 characters is truncated. Expect follow-up requests for specific lines of a long file through `view_range`, the optional `[start_line, end_line]` field for text-file views:

```json
{"command": "view", "path": "/memories/notes.txt", "view_range": [200, 300]}
```

Because the memory tool is client-side, your application is what answers both kinds of call.